**True or false? Four beliefs about Ruby and Message Batches**

Each statement below concerns Message Batches in the Claude API (many requests submitted together, replies fetched later) as used through the Ruby SDK. All four are false.

**"Output comes from `client.messages.batches.results`."**
The Ruby SDK defines no such method. Output is read by passing the batch ID to `results_streaming` and iterating:

```ruby
client.messages.batches.results_streaming(batch.id).each do |entry|
  result = entry.result
  puts "#{entry.custom_id}: #{result.message.stop_reason}" if result.type == :succeeded
end
```

**"A result marked `:succeeded` holds a complete answer."**
It may not. That type also covers replies that were refused and replies that were cut off. The field that separates these cases is `result.message.stop_reason`, which is why the loop above prints it. Check it before treating a reply as finished work.

**"`"ended"` and `:ended` are interchangeable when polling."**
Batch statuses arrive as Symbols, and so do result types. A test against the String `"ended"` is never true, so a loop built on it does not exit. This version does:

```ruby
sleep 60 until client.messages.batches.retrieve(batch.id).processing_status == :ended
```

**"A `BaseTool` or `BaseModel` class can go straight into a batch request."**
The `params` of a batch request, which is the hash holding its message settings, takes neither kind of class. Supply hashes there. An existing class is still useful as the origin of the schema, which `.to_json_schema` returns:

```ruby
schema = InvoiceFields.to_json_schema # InvoiceFields is your own class
```